Priya, an HR coordinator at a charter school, has a dense Paycor report that she only partly understands. She also has to write a short note to staff based on it.

Both jobs fit what the Paycor WISE Assistant plugin offers in Claude. The plugin connects Claude to Paycor's workforce intelligence experience, and with it Claude can summarize and explain available Paycor information. Reports are one named example and process guidance is another. Claude can also help draft HR-related content or transform it, working from accessible information.

Priya would first ask Claude to summarize and explain the report, then ask for help drafting the staff note. The conditions matter here: the summaries and explanations cover Paycor information that is available, and the drafting is based on information that is accessible. The plugin's listing groups these abilities under the phrase "Turn information into understanding."